**Permissions on `~/.claude` for `/resume` on an SSH host**

`~/.claude` on a Linux or macOS SSH host should be writable by the SSH user alone when people use `/resume` in Claude Desktop (Amazon Bedrock, 6.28899.6 or later). Claude Desktop checks a Claude Code session file's owner and mode, nothing finer, and only where the host can tell who owns a file. On such a host, it refuses a file that another user owns, or that the file's group or everyone can write. The refusal applies at the selection and again at the first message.